To tell where a connector came from in a `GET /v1/organizations/connectors` response, read two fields: `directory_connector` contains the directory listing or null for a custom connector, and `installation_source` reads `directory` or `custom` to match. Whether managed sign-in through the identity provider is on appears in `managed_auth`, and the time the organization added the connector is in `created_at`. A display name that cannot currently be read leaves `name` null. These fields sit on the object with `type` `connector` and an `mcpsrv_` ID in the beta Claude Connectors API for Claude Enterprise organizations.